Out of habit, Jamal asks Claude to start repairing the failing checks on his pull request from his own session, as he has done for months. This time the request fails. Looking at the pull request on GitHub, he spots a label he hasn't seen before: `claude-pr-steward-watching`.

The label means that PR Steward, an agent in public beta on Claude's Team and Enterprise plans, is watching the pull request. What Jamal requested is auto-fix, which works on failing checks and review comments in his own sessions, acts as him, and counts against his own usage. A request to auto-fix a pull request that PR Steward is watching fails.

Jamal can leave the checks to PR Steward, which acts as the Claude GitHub App and bills his organization. If he wants it off this pull request, he can remove the label or comment `@claude stop`.